A command-line tool that drafts release notes loops over a Claude response stream in PHP. Its author wants only the words on the terminal, but the loop hands over event objects, and not all of them carry text.

In the Claude PHP SDK, two class checks pick out the text. A `RawContentBlockDeltaEvent` is an event carrying a delta, meaning an incremental piece of a content block. When that delta is a `TextDelta`, the new text is in `$event->delta->text`. Both classes are imported from `Anthropic\Messages`:

```php
use Anthropic\Messages\RawContentBlockDeltaEvent;
use Anthropic\Messages\TextDelta;

$stream = $client->messages->createStream(
    model: 'claude-opus-5-6',
    maxTokens: 64000,
    messages: [['role' => 'user', 'content' => 'Draft release notes for a bug-fix update']],
);

foreach ($stream as $event) {
    if ($event instanceof RawContentBlockDeltaEvent && $event->delta instanceof TextDelta) {
        echo $event->delta->text;
    }
}
```

The named parameters shown here need SDK v0.5.0 or later.